A data engineer joins a weather-quiz app whose company has both a direct Anthropic account and one run through AWS. Nobody set up a profile for him, yet he gets into the Claude Console on his first try. Now he wonders where the user came from and which account he's looking at.

Both answers follow from how Claude Platform on AWS, the Claude API platform billed through AWS Marketplace, handles sign-in. The first time someone signs in through the AWS Console, the platform provisions their Claude Console user just-in-time, meaning it's created at that moment rather than in advance.

A session started this way is scoped to the Claude Platform on AWS organization, not the direct one. To confirm, he looks at the bottom-left of the Claude Console sidebar, where an **Account managed by AWS** indicator appears.